**How cursor pagination works in Claude Managed Agents**

Claude Managed Agents, a beta part of the Claude API, returns long lists one page at a time. Most of its list endpoints share a single scheme built on a cursor, which is an opaque value that the server hands out to mark a position in the results. A client does not build or interpret a cursor. It only stores the value and sends it back.

Two query parameters drive the request. `limit` sets the maximum number of items on a page. `page` carries a cursor taken from an earlier response, and it accepts either a `next_page` value or a `prev_page` value.

In the response, `next_page` is the cursor for the page that follows. Once the results run out, the field is `null`, so a hand-written loop stops when it sees that value.

Endpoints that support sorting add a third query parameter, `order`, with the values `asc` and `desc`. The sort direction is encoded in every cursor: a cursor remembers the `order` of the request that produced it. Presenting that cursor together with a different `order` fails with HTTP 400.

This restriction covers `order` alone. Filters and `limit` may differ from one paginated request to the next. A client can fetch a first page with a small `limit`, then pass the returned `next_page` as `page` with a larger `limit`, and the request is valid as long as the sort direction is unchanged. To reverse the sort, the client drops the cursor and starts again from a request with no `page` value.